A support lead at a bicycle retailer updated Claude's guidance for the returns Slack channel at noon, telling it to mention a new drop-off location. The API call succeeded, yet a session that a colleague had started that morning went on without the new direction.

The guidance is the `instructions` field of a Claude Tag Bundle, which is a named set of access that Claude can use in a Slack channel or workspace. She changed it with Update Bundle, `POST /v1/organizations/claude_tag/bundles/{bundle_id}`, in the Claude API's beta Claude Tag organization API.

The timing explains the symptom. Sessions that start after the change use the new instructions, while sessions already running keep the ones they started with. The morning session began before noon, so it holds the old text. To see the new instructions in effect, she checks a session that started after the update.